Decide how a criterion should read in a hillclimb `report.html`, and the metric type follows. For a percentage with an n/N count, choose `"binary"`. When a mean with its standard deviation is wanted, choose `"float"`. If the score is a float with an `explanation` attached to every repetition, choose `"judge"`. The choice is recorded in `kind` on the `Metric` object in the hillclimb/v2 `state.json`.

```json
{ "id": "tone", "kind": "judge" }
```